**I figured every EFS role gets identical access to the bucket's KMS key. Why do the statements differ?**

Key access is set per role. For Enterprise Frontier Safeguards (EFS, in beta) customer-owned storage on Amazon S3, the seven IAM roles fall into four groups:

| Role ending | Actions on the bucket's KMS key |
| --- | --- |
| `ingest`, `maintenance`, `transcripts`, `review` | `kms:GenerateDataKey`, `kms:Decrypt` |
| `read` | `kms:Decrypt` |
| `verify` | `kms:GenerateDataKey`, `kms:Decrypt`, `kms:DescribeKey` |
| `media-erasure` | None |

That makes `verify` the only role with `kms:DescribeKey`. The `read` role can't generate data keys, and `media-erasure` can do nothing with the key. If you build the roles with your own tooling, copy these permissions from the CloudFormation template and fill in your key's ARN.